# How to Test an Item-Management Command Built on MCP Tools

This procedure tests a Claude Code plugin command that uses MCP (Model Context Protocol) tools, following the tool-usage guide in the mcp-integration skill of Anthropic's plugin-dev toolkit. The command under test uses the guide's CRUD (create, read, update, delete) pattern, which pre-allows four tools in the frontmatter:

```markdown
---
allowed-tools: [
  "mcp__plugin_api_server__create_item",
  "mcp__plugin_api_server__read_item",
  "mcp__plugin_api_server__update_item",
  "mcp__plugin_api_server__delete_item"
]
---
```

Every operation has its own section in the command body, and the delete section asks for confirmation first. The guide also recommends an "MCP Tools Used" section that gives each tool's purpose and notes prerequisites, such as authenticating to the service before the command is run.

## Set up and run locally

1. Configure the MCP server in `.mcp.json`.
2. Install the plugin locally in `.claude-plugin/`.
3. Run `/mcp` to verify that the tools are available.
4. Test the command that uses the tools.
5. Check the debug output with `claude --debug`.

## Cover three kinds of scenario

Begin with successful calls. Create test data in the external service, run the command that queries it, and verify that the correct results come back.

Next, provoke errors. Try the command with missing authentication, with invalid parameters and with resources that do not exist, and verify that each error is handled gracefully.

Finish with edge cases. The guide names four: empty results, maximum results, special characters and concurrent access.